No key is ever handled by the browser in this self-hosted web console, since credential resolution happens on the server. Bearer tokens beginning `sk-ant-oat0…` go in `ANTHROPIC_AUTH_TOKEN`, and `ANTHROPIC_API_KEY` is also accepted. Workload Identity Federation environment variables or an Anthropic CLI profile work as well. This is the credential setup of The Research Desk, a Claude Managed Agents workshop app from anthropics/cwc-workshops.